**`IMPROPER_MEETING_STATE`, `INVALID_PARAMETERS` and `OPERATION_LOCKED`**

These three names are error types of the Zoom Video SDK for web, as listed in the Zoom plugin's error reference. `IMPROPER_MEETING_STATE` means the client is not in a meeting, and its common cause is a call made at the wrong lifecycle stage. `INVALID_PARAMETERS` means the parameters are wrong, a bad user ID being one example. `OPERATION_LOCKED` means a property is locked, commonly because a feature is disabled.